`/seo-audit`, a search engine optimization skill in Anthropic's Marketing plugin (anthropics/knowledge-work-plugins on GitHub), directs Claude to collect four inputs from the user and to ask before proceeding if they are not provided. The first is a URL or domain to audit, or a topic or keyword when running in keyword research mode. The second is the audit type. The remaining two, target keywords or topics and competitors, are marked optional.